**From an informal description to a concrete idea**

A person with a rough idea does not need requirements jargon to get started with Claude. Plain statements are enough, such as the task that is impossible today, the people it touches, the improvement hoped for, or the things to leave out. Claude responds like an analyst and probes scope, users, constraints, and the definition of success, and the conversation continues until the idea is concrete. These are the first two steps toward an `intent.md` proto-spec in Anthropic's AI-native SDLC playbook.